**Five values handed from the shell to tunnel setup**

A tunnel, a federation rule, an organization, a workspace and an identity token: these are the inputs that provisioning an MCP tunnel with programmatic access can take. On Claude Platform, where the feature is in research preview, the operator sets them in the shell, for example:

```bash
export ANTHROPIC_FEDERATION_RULE_ID=fdrl_...
export ANTHROPIC_ORGANIZATION_ID=00000000-0000-0000-0000-000000000000
```

The other three are `ANTHROPIC_IDENTITY_TOKEN`, plus `TUNNEL_ID` for attaching to an existing tunnel and `ANTHROPIC_WORKSPACE_ID` for a rule in a non-default workspace. All five reach the container through the compose file's `setup` service.